Halfway through a chat, a veterinary clinic's lab assistant orders a slow blood panel analysis. Its developer planned to introduce the async tools wait tool at that moment, in a conversation that the Claude Messages API already keeps on the server. The request fails with a 400 error.

The conversation is a message thread (beta, header `message-threads-2026-08-12` on every request). A thread opens with a create request, `"thread": {"type": "create"}`, which carries the full `messages`, `system` and `tools`. Every later turn is a continue request holding only the new messages, and sending `tools` there, even as `null`, is a 400.

That leaves one place to declare the wait tool: the `tools` list of the create request. The clinic's code should include it on the first turn, even if no slow analysis has been ordered yet, because that thread has no later opportunity to receive it.